SSH sessions in the Code part of Claude Desktop began ignoring a project's plugin settings on the local computer in v6.28899.2 (2026-11-19), a change marked as breaking. It had two effects. Project-scope and local-scope plugins no longer reach the same path on the SSH host, so they need to be installed on the host or at user scope. User-scope plugins that the project turned off now do reach the host, unless managed or user settings stop them.